Rafael leads a small team that plans to hook its new Python Model Context Protocol (MCP) server up to Claude next week. On the last project, basic tool bugs surfaced only after integration, and he wants a checkpoint before that stage this time.

He can ask the team to test the server first in the MCP Inspector, the browser-based testing environment built into the Python MCP SDK. It saves time because developers catch issues early and verify functionality before the server is integrated with Claude or any other application. Each developer activates the project's Python environment and runs:

```bash
mcp dev mcp_server.py
```

They then open the printed URL, run each tool with sample inputs, and check the results. The command now starts Inspector version 2, which requires Node.js 22.19 or later.